**How do I ask Claude Opus 5.6 a "what if" follow-up in Python so it builds on what it already worked out?**

Keep one `messages` list and add the entire first response to it. With thinking on, `first.content` holds thinking blocks (Claude's reasoning before the answer) alongside the text, and sending all of it back is how Claude retains that earlier reasoning. Pass the blocks unchanged, empty ones included.

```python
import anthropic

client = anthropic.Anthropic()

messages = [
    {"role": "user", "content": "Three friends split a $96 dinner "
     "with an 18% tip. What does each pay?"}
]

first = client.messages.create(
    model="claude-opus-5-6",
    max_tokens=16000,
    thinking={"type": "adaptive"},
    messages=messages,
)

messages.append({"role": "assistant", "content": first.content})
messages.append({"role": "user", "content": "And if a fourth friend joins?"})

second = client.messages.create(
    model="claude-opus-5-6",
    max_tokens=16000,
    thinking={"type": "adaptive"},
    messages=messages,
)

for block in second.content:
    if block.type == "text":
        print(block.text)
```

The type check prints only the answer, since the first block isn't always text.